An organization may want search results only from approved sources, may want certain sites kept off limits, or may want to decide whether searching happens at all. The first goal is served by a domain allow list, which names the domains Claude can search and retrieve from. The second is served by a domain block list, which keeps Claude away from domains that may hold sensitive, competitive, or inappropriate content. For the third, administrators use organization-level management to allow or prohibit the feature. Anthropic announced these three admin settings on May 7, 2025 for the Anthropic API's web search tool.